**What's SEP-2149 actually for?**

It sets out how the Model Context Protocol's collaborative groups are run. SEP-2149, a Specification Enhancement Proposal created on 2025-01-15 and now Final, establishes two things: shared governance rules, and a standardized charter template that each group uses to describe itself. Both cover MCP's two group types, Working Groups (WGs) and Interest Groups (IGs). The proposal responded to community feedback that the delegation of authority was unclear and that processes were inconsistent from one group to the next. As a Final SEP it records the accepted design, so later changes are not reflected in it.